**How do I tell which Workspace a Claude API key belongs to?**

Some of our keys sit in the default Workspace. I expected those to come back with a blank or placeholder ID that I'd have to special-case. Do they?

They don't need special handling. The `scope` field of the `BetaAPIKey` object, returned by beta organization endpoints such as Disable API Key, shows where a key belongs. A key in a Workspace has a scope shaped like this:

```json
"scope": {
  "type": "workspace",
  "workspace_id": "wrkspc_01AbCdEfGhJkLmNpQrStUvWx"
}
```

The `workspace_id` is the Workspace's real ID even when that Workspace is the organization's default one. A key with no Workspace has `{"type": "organization"}` as its scope instead.